Before generating a client library, a backend engineer at a university IT department needs two addresses: where the machine-readable definition of Zoom's room connector endpoints is published, and which host his requests should go to. The Zoom plugin's reference for the Zoom Conference Room Connector (CRC) API, `crc.md` in Anthropic's knowledge-work-plugins repository, names both. The canonical source of the endpoints is an OpenAPI JSON document at https://developers.zoom.us/api-hub/crc/methods/endpoints.json, and the base URL of the API is `https://api.zoom.us/v2`. Paths in the reference are written without the base URL, so he appends them to it. Listing managed rooms, for example, uses this address:

```
GET https://api.zoom.us/v2/crc/managed_rooms
```

Authentication details are kept in a separate reference file, `authentication.md`.